An attorney who just moved from a law firm to a company's legal department starts configuring a contracts assistant. Early on, it asks what kind of place she works in, and she wonders why.

The cold-start-interview skill of Anthropic's Commercial Counsel plugin (`commercial-legal`, in anthropics/claude-for-legal) asks for the practice setting once, early, so that the escalation questions in Part 3 of the interview branch correctly. The choices are:

- solo or small firm with no hierarchy
- midsize or large firm
- in-house
- government, legal aid or clinic
- a practice that fits none of these

She picks in-house. Claude records the answer on a `**Practice setting:**` line under `## Who we are` in the practice profile, the file that captures how her team works, and shapes the `## Escalation` section to match.